**A refused custom tool request gets no execution and no reply**

Imagine a Ruby service that runs database migrations as a custom tool for a Claude Managed Agents (beta) session. Some requests should never reach the migration code, and others should wait until they have been confirmed. The service learns which case applies from a single field on the incoming `agent.custom_tool_use` event. A request marked `deny` is left unexecuted and unanswered, while one marked `ask` is held until its confirmation has been given. That field is `evaluated_permission`, and the service inspects it ahead of running any tool.